**We tag everything heavily and have a lot of skill folders. What limits will we hit on `anthropic_beta_bedrock_agent`?**

For skills, the Anthropic Terraform provider's `anthropic_beta_bedrock_agent` resource accepts up to 20 folders in `skills`. For tagging, `metadata` is an arbitrary string map capped at 16 key-value pairs, with keys up to 64 characters and values up to 512 characters. Both arguments are optional, as are `system` (the system prompt of the Amazon Bedrock agent) and `description` (what the agent does).

```terraform
description = "A general-purpose starter agent."
metadata    = { foo = "bar" }
skills      = [{ sandbox_path = { path = "/workspace/skills" } }]
```

A null `skills` value is treated as an empty array.